**Registering a key held in AWS KMS**

You have created a key in AWS KMS and want Claude Platform to use it as a customer-managed encryption key (CMEK). Copy the key ARN, choose a display name, and create an external key through the Admin API. In the Python SDK the method is `client.organization.external_keys.create`, and the ARN goes in `kms_arn`. Claude Platform on AWS has separate CMEK setup steps.

```python
client = anthropic.Anthropic()

key = client.organization.external_keys.create(
    display_name="<friendly-name>",
    geo="us",
    provider_config={
        "type": "aws",
        "kms_arn": "<key-arn>",
    },
)
print(f"id: {key.id}")
```